Eighteen tools make up the set that Claude gets from one bookkeeping connector, and six of them are listing tools: `orla_list_accounts`, `orla_list_budgets`, `orla_list_categories`, `orla_list_payments`, `orla_list_shared_expenses` and `orla_list_transactions`. The set also holds `orla_book_transaction`, `orla_amend_transaction`, `orla_set_budget` and `orla_add_shared_expense`. As the shared prefix indicates, these belong to Orla, whose connector appears in the Claude marketplace and opens a user's books for reading and light bookkeeping.